**Can I switch on cache diagnostics only after I notice a miss?**

*I tried passing the last response's ID once cache reads fell, and got `previous_message_not_found`.*

That approach comes too late. The Claude API stores a fingerprint (hashes and token-count estimates) only for requests that include the `diagnostics` object. The type `previous_message_not_found` means that no fingerprint exists for the `previous_message_id` you supplied, and it is not evidence that your request changed.

An earlier request without the `diagnostics` object is one typical cause. The others are an earlier request from a different workspace, and too much time passing since it was sent. Include the object on every turn, starting with `"previous_message_id": null`, and keep consecutive turns close together in time.